A plan like "repeat this check, take a different path depending on the result, then merge the outputs" cannot be handed to the Workflow tool in Claude's Python orchestration mode example. That tool takes subtask strings in a flat list and nothing richer, because the example was deliberately kept minimal. Harnesses built for real workloads typically let the model write the loops, branches and reduce steps as a brief program, executed in an interpreter that is isolated. These programs are called sandboxed orchestration scripts.